Public scores for a newly released model reveal little about how it will handle a particular scientist's tasks, and releases are frequent. A personal benchmark answers the question within minutes, and the measurement can be repeated for each new model. It pairs with a decision made ahead of time about what to do once AI does get better. Claude Academy's AI Fluency for Scientists (beta) recommends this approach in "Set benchmarks for the progress that matters to you."